**Our identity provider nests roles inside an array, one object per application. Can the Claude apps gateway pull groups out of that?**

Yes. In the `oidc` section of `gateway.yaml`, the file that configures the Claude apps gateway, use `groups_jsonpath` in place of `groups_claim`. The `groups_claim` option names the id_token claim that carries group membership, as a flat key or a JSON Pointer. `groups_jsonpath` is meant for the case you describe, where the identity provider (IdP) sends roles in a list of objects, such as one entry for each application.

Check versions before you add it. Every gateway replica must be on v2.1.331 or later, since an older gateway that finds this key in its configuration fails to boot.